# Why the Morning Plant Pulse Has No Approval Gates

Claude for Manufacturing is a plugin in Anthropic's `claude-plugins-official` repository, offered as an unmaintained reference implementation. Its `morning-plant-pulse` skill chains `data-consolidate`, `daily-production-report` and a publish step, so that a production report exists before the morning meeting. An approval gate is a pause in which a person consents before something is changed. This chain has none, by design.

The reasoning starts from what the chain touches. It is read-only and writes to no system of record, and the skill calls that the whole reason it can be scheduled. Work that would need a gate is kept out of the chain. The reschedule proposals it produces, for example, are drafts for the scheduler and are never applied.

Two writes happen without a gate. The first is publishing the site's Operations Command Center dashboard, which goes to the user's own artifact store rather than to M365 or any system of record, and which remains private until the user shares it. The second is the `## Dashboards` line on the Open work page, where the dashboard's URL is kept, and it is ungated for the same reason. The skill adds a condition on reporting that write: Claude is told never to say the page was saved unless `saved` returned ok in that run.

One block is off limits. The chain never touches `## Plant context`, the block that supplies settings such as the production-day range. Changing it takes two turns and an approval, and nobody is present during an unattended run to give one.

Being safe to schedule differs from being scheduled. The plugin does not schedule itself: it supplies a run that can execute unattended, and the host supplies the trigger. The skill therefore lets Claude describe the run as overnight, but forbids telling a user that the report has been scheduled.